Owning an Azure subscription covers only half of the cloud-side work of linking it to an Anthropic organization. A subscription owner runs the second of two setup commands from the Verification Portal. The first belongs with someone in a Microsoft Entra role, for example Cloud Application Administrator. If other people will run them, your message needs the directory (tenant) ID next to the commands. Together, the two commands grant what the portal's linking steps call verification access.